Sometimes the Anthropic Java SDK rejects a Jackson release that the developer knows for certain to be compatible. Jackson is the SDK's JSON library, and the rejection takes the form of a runtime exception. In that situation the version check can be switched off, at the price of losing any guarantee of correct SDK behavior. The setting that does it is `checkJacksonVersionCompatibility`, which `AnthropicOkHttpClient` offers and `AnthropicOkHttpClientAsync` offers as well.